**`BetaComputerConfirmContext`**

`BetaComputerConfirmContext` is the argument of a `confirm` approval function in the beta computer toolset for Claude. Python imports it from `anthropic.tools.computer`, and TypeScript from `@anthropic-ai/sdk/helpers/beta/toolsets`. The tool's name is in `context.member` and the call's input in `context.input` (`ctx.member` and `ctx.input` in TypeScript). The function answers with a boolean and goes to the driver's constructor. In this Python example, `MyDesktop` is your driver class, `display` your desktop handle, and `ask_user` your prompt function.

```python
from anthropic.tools.computer import BetaComputerConfirmContext

def confirm(context: BetaComputerConfirmContext) -> bool:
    return ask_user(f'Allow the "{context.member}" tool?')

desktop = MyDesktop(display, confirm=confirm)
```